An existing organization might contain protected health information (PHI) already if its company has a Business Associate Agreement (BAA) plus Legacy Zero Data Retention (ZDR). An admin at that company who is preparing for Enterprise Frontier Safeguards (EFS), a Claude Platform beta, shouldn't link this organization from a different one, shouldn't give **No** as the answer when asked about its PHI, and shouldn't ask for it to be recorded as processing no PHI. The goal of all three precautions is to keep it free of Anthropic's no-PHI record.